A reader who wants the exact equations, parameters, scenarios or validation behind a trial forecast turns to the appendix, while one who wants the reasoning reads the narrative. That reasoning is a prose argument following the simulation model stage by stage, explaining which data and which modelling choice stand behind every adjustment. Tables carry the numbers and figures back up the case; a grid of values with scraps of linking text between them is not acceptable. The split comes from the report style guide of clinical-trial-forecast, a skill in Anthropic's life-sciences GitHub repository.